**Troubleshooting tool use with the Messages API: four symptoms**

These entries apply to an application where tool use already works, meaning that Claude calls a tool you defined and receives the result after your code runs it. The Claude Academy course "Tool use with the Messages API" names all four symptoms as problems that show up at this stage, and it teaches which fix fits which problem.

**Symptom: Claude picks the wrong tool.**
Reread your tool descriptions. Each description should tell Claude when to use that tool, so check whether yours name the situations that call for it.

**Symptom: your backend rejects a call.**
Compare the rejected input with the tool's JSON schema. If the two disagree, look at strict tool use, a Messages API feature that makes Claude's tool input match your JSON schema. You have to turn it on.

**Symptom: the spinner freezes.**
Streaming gives the interface something to display during the wait. With streaming, an application can show which tool Claude chose as soon as the tool's name arrives.

**Symptom: input tokens grow with every tool result.**
Two techniques cut the cost of input tokens in tool use. One is prompt caching and the other is programmatic tool calling.

The course handles these problems one at a time and in order. Each main lesson shows how Meridian, a fictional engineering consultancy, fixed one problem, and most lessons open with a short video.